**Q: I'm building a native Android app that needs Zoom Contact Center chat and video. Is there anything in Anthropic's plugin repos that helps Claude with that?**

Yes. The partner-built Zoom plugin in Anthropic's GitHub repository anthropics/knowledge-work-plugins includes a skill named `contact-center/android`, defined in partner-built/zoom-plugin/skills/contact-center/android/SKILL.md. The Zoom plugin is a Claude plugin for planning, building and debugging Zoom integrations, and this skill is the part devoted to the Zoom Contact Center SDK for Android.

Its description lists what it is meant for: native Android integrations for chat, video, ZVA and scheduled callback, along with campaign mode, service lifecycle and rejoin handling. Chat and video in a native app fall directly within that scope.